Someone who wants Claude Code to backtest Python strategies, check the data behind them, scan for look-ahead and give an honest reading of a curve-fit verdict can look to the Thuztra plugin in the Claude marketplace. According to the plugin's listing, these are the tasks it teaches Claude Code to carry out in the Thuztra desktop app, which runs the backtests and issues the curve-fit verdict.